A journalism student has been running the multi-agent research system from Anthropic's GitHub repository anthropics/claude-agent-sdk-demos to build reports. A statistic she heard on a podcast sounds doubtful, and she wants to test that one statement without ordering a whole research report.

The project has a slash command for this. A slash command is a short instruction that begins with `/`, and this one is used as `/fact-check <claim>`, with the statement to verify typed after the command name. Its purpose is to fact-check claims or verify information.

If she wants to read exactly what the command asks Claude to do, it is defined in one Markdown file:

```
research-agent/.claude/commands/fact-check.md
```

It sits alongside the project's other commands, `/research <topic>`, `/competitive-analysis <company>` and `/market-trends <industry>`.